A travel writer is spending a week in a region she has never visited, and she wants Claude to help her find places to walk and things worth seeing outdoors. She is browsing the Claude marketplace for something that would give Claude that kind of local information.

The listing that fits her need is the komoot connector, which appears in the Claude marketplace with the tagline "Discover outdoor routes and highlights". It connects Claude to komoot, which helps people discover outdoor routes and points of interest near any location. Because komoot works near any location, her unfamiliar region is a reasonable place to search. To set it up, she opens the komoot listing and uses its "Add to Claude" link, which opens in a new tab. The connector then lets Claude find routes and highlights from komoot.